Anthropic's page for the webinar "Claude in Microsoft Foundry: control the cost, prove the value" (scheduled for November 12, 2026) names four ways to lower the cost of any Claude workload in Microsoft Foundry. They are choosing the right model, setting effort, caching prompts, and trimming instructions. The page lists them first among the things attendees would learn.